Kwame, a mobile developer, has been using the same isolated folder for a Claude Code feature branch all week. Today Claude Code stops with an error that begins `Refusing to use <path> as an isolation worktree`. He is puzzled, because he wasn't creating anything new.

A worktree is a separate git working directory with its own branch. Before Claude Code adopts a directory as the isolated checkout for a session or a subagent, it examines that directory's git identity. The error means that this check ran and Claude Code declined the directory.

The check is not limited to new worktrees. Claude Code applies it when creating a worktree, when entering one that already exists, and when reusing one from an earlier run, which is Kwame's case. The remainder of the message gives the specific reason.